**Q: I've been told Amplitude is the only analytics tool included with Anthropic's product-management plugin. True?**

No, there are two. The product-management plugin in Anthropic's knowledge-work-plugins repository includes MCP connections, its links to outside tools, for both Amplitude and Pendo. The plugin's README lists them together as "Product analytics (Amplitude, Pendo) for usage data, metrics, and behavioral analysis."

Product analytics is one of the plugin's seven connection categories, alongside chat, project tracker, knowledge base, design, user feedback, and meeting transcription. A team that uses Pendo therefore has an included connection, just as an Amplitude team does. For analytics tools other than those two, the README points to the plugin's CONNECTORS.md file, which lists alternative tools in each category.